It is earnings season, and Mei, a research analyst, has more company calls on her calendar than she can join. Between calls she chases replies from several people and types figures she has already typed elsewhere. She wonders whether anyone building AI tools has started from a week like hers.

Anthropic and Rogo did, in the way they introduce their on-demand webinar "Building Long-Running Agents for Finance with Rogo and Claude". Their framing has two parts. An analyst who covers around 20 companies can't attend every call during earnings season. Much of the remaining work is manual and repetitive, and the examples given are coordinating across several parties and entering the same data again and again.

From that problem the session turns to long-running, event-based agents, which operate in the background, wake when an event occurs and advance work unprompted.